The treasury lead at a Web3 startup keeps some funds in lending and liquidity pools and the rest as plain tokens in the same wallet. When comparing records, he wants to tell the two kinds apart at a glance.

Each per-wallet card in the report from the tres-asset-balance-validation skill, part of the TRES Finance plugin for Claude Code, is built that way. At the top sits a purple-themed DeFi Positions box. Its position assets carry a purple dot indicator, a protocol label and dual status badges: a position row with a TRES match shows `POSITION` plus `MATCH`, `MINOR` or `MAJOR`.

Below it is the regular tokens table. For each asset it lists the symbol, chain, TRES amount with fiat value, DeBank amount with fiat value, delta % with the fiat delta, and a status badge.